**Stop sequences and JSON output**

A stop sequence gets rid of text that Claude would otherwise write after the JSON. The Claude Cookbook recipe "Prompting Claude for JSON mode" (March 3, 2024) lists it among its prompting techniques for reliable JSON without constrained sampling. It addresses the end of the reply, whereas prefill, a partial assistant message accepted only on Claude Haiku 4.5, addresses the preamble at the start. The stop-sequence technique works on every Claude model.